`max_tokens` on a request to Claude Haiku 5.5 (`claude-haiku-5-5`) covers more than the visible answer. This model thinks by default, and its thinking counts toward the limit. A request that expects a single word back therefore still needs headroom. Anthropic's Python example of sentiment classification with the Message Batches API sets `max_tokens=1024` for its one-word labels.

```python
params = MessageCreateParamsNonStreaming(
    model="claude-haiku-5-5",
    max_tokens=1024,  # thinking counts toward this limit
    output_config={"effort": "low"},
    messages=[{
        "role": "user",
        "content": "Classify as positive/negative/neutral (one word): It's okay, nothing special."
    }]
)
```